**A follow-up message bounces off a capped session**

Your application sends another instruction to a session that has spent up to its cap, and the reply is status 400. Claude Managed Agents (beta) refuses anything that would start fresh work in that condition. The error names what the session will still take, namely events that settle work in progress: `user.interrupt`, `user.tool_result`, `user.custom_tool_result` and `user.tool_confirmation`. The rejected instruction was a `user.message`, which is a work-starting event.